When a subagent's report looks wrong and the session-level stream doesn't show all of its tool calls, that subagent's own events are the place to look. Claude Managed Agents (beta) serves them either as a stream or as a list. The Python SDK calls are:

```python
# as a stream
client.beta.sessions.threads.events.stream(thread_id, session_id=session_id)

# as a list
client.beta.sessions.threads.events.list(thread_id, session_id=session_id)
```

The streaming call maps to `GET /v1/sessions/{sid}/threads/{tid}/stream`, and the listing call maps to `GET /v1/sessions/{sid}/threads/{tid}/events`.